**Am I right that CodeRabbit can be used from Slack for more than code review?**

You are. CodeRabbit, the Claude-powered code review platform in the Claude Marketplace, brings codebase understanding into Slack across a range of work. Its listing names planning, review, ticket triaging and incident response, and it says this is available without switching tools. A team triaging a ticket or responding to an incident in Slack can therefore get knowledge of its codebase there. The listing presents this capability under the heading "Bring code intelligence into your workflow."